Where the workspace ID belongs in a request to delete an environment depends on the cloud platform. If the URL has the shape `/projects/.../locations/global/workspaces/.../invoke/v1/environments/...`, with project and workspace embedded in the path, the call targets Google Cloud (Anthropic managed). If the workspace arrives in an `anthropic-workspace-id` header, the call follows the Claude Platform on AWS example. Both forms invoke the Claude API's beta Delete Environment endpoint.